Auto-complete offered two similar class names to a Java developer connecting a gym's workout-plan writer to Claude on Amazon Bedrock. He had added only one dependency, `com.anthropic:anthropic-java-bedrock`, next to `anthropic-java`, so which class was right?

Both belong to that artifact of the Anthropic Java SDK, and the Bedrock endpoint being called settles the choice. For `bedrock-mantle`, the class is `BedrockMantleBackend`. For the `InvokeModel` API on `bedrock-runtime`, it is `BedrockBackend`. His team's setup notes named `bedrock-runtime`, which leads to this client:

```java
AnthropicClient client = AnthropicOkHttpClient.builder()
    .backend(BedrockBackend.fromEnv())
    .build();
```

Had the notes said `bedrock-mantle`, the middle line would read `.backend(BedrockMantleBackend.fromEnv())`. Each of the two classes can be created with `builder()` instead of `fromEnv()`.